Finding out whether a share has started, resumed or stopped in the Zoom Video SDK for Windows begins with a null check and one call. The Zoom plugin's example, published in Anthropic's knowledge-work-plugins repository, does both on `IZoomVideoSDKShareAction* pShareAction`. That pointer is the third of three parameters, after `IZoomVideoSDKShareHelper* pShareHelper` and `IZoomVideoSDKUser* pUser`, all received by the callback `onUserShareStatusChanged`.

```cpp
if (!pShareAction) return;

ZoomVideoSDKShareStatus status = pShareAction->getShareStatus();
```